Designers of a home-renovation planning app sketched an "unlimited mode" switch that staff could flip on for a tricky project and flip off afterwards, restoring the run's spending limit.

The switch cannot work in both directions. In Claude Managed Agents, a session budget (the hard spend cap set at creation) is removed by updating the session with a null value:

```json
{"budget": null}
```

The `session.updated` event then carries `budget: null`. There is no separate flag announcing removal, so the app's event handler should check for that null. Removal resumes work that was paused at the cap, but it is one-way: a removed budget can never be re-added to that session.

To keep a ceiling, the app should change the cap instead. Staff can raise it and later lower it, provided each new value is strictly greater than the session's consumed list cost. Amounts are in cents, so `"500"` is $5.